**Where Claude's beta Messages API reports prompt-cache divergence**

Request-level information about prompt-cache divergence comes back in the response only if the request asked for it. A call to the beta Messages API that omits `diagnostics` gets `null` in that part of the response. A call that includes it also gets `null` when no divergence in the prompt cache was detected. The response field has the same name as the request input, `diagnostics`, and its non-null form is the `BetaDiagnostics` object.